A plant scientist studies a crop and has her own genome sequence and gene annotation files. She wants to analyze her RNA sequencing data against them, but she has never built an alignment index.

nf-core/rnaseq 3.22.2 accepts a custom reference. The reference page in the nextflow-development skill of Anthropic's Bio-Research plugin shows three parameters for it:

```bash
--fasta /path/to/genome.fa \
--gtf /path/to/annotation.gtf \
--star_index /path/to/star/  # Optional, builds if absent
```

The `--fasta` parameter takes the genome FASTA file, and `--gtf` takes the annotation file. The third, `--star_index`, points to a pre-built index for the STAR aligner. It is optional, and the pipeline builds the index when it is absent. The scientist can therefore pass only `--fasta` and `--gtf`. A lab that already has a STAR index can supply its path as well.